# Code review: a Python sensitivity label rule for Inference hooks

This review covers a Python function on an AI security server, the endpoint that returns allow or deny verdicts for Inference hooks (Claude Enterprise only). It handles file frames, the messages that beta file checks send for uploads. `answer` is the frame's `file.sensitivity_labels.type`, and `label_ids` holds each `label_id` from `labels`. The returned strings are the server's internal decision.

```python
def decide(answer, label_ids, blocked_guids):
    if answer == "found" and any(i in blocked_guids for i in label_ids):
        return "deny"
    return "allow"
```

**What is right.** On `found`, `labels` lists up to 16 Microsoft Purview sensitivity labels, and denying when a `label_id` matches a blocked GUID is correct.

**Problem 1: unstated policy.** There are four answers: `found`, `unreadable`, `not_applicable`, and `not_checked`. The rule must say what happens to `unreadable` and `not_checked`, and unknown values should follow the `not_checked` path.

**Problem 2: no match becomes allow.** The list may be empty or incomplete, so a miss doesn't prove that the file lacks the organization's labels. An empty list calls for the unlabeled-file policy.

**Problem 3: sublabels.** Files name just the label that was applied, so `blocked_guids` needs every sublabel's GUID as well.

The revision delegates to `policy`, an object that the organization writes:

```python
def decide(answer, label_ids, blocked_guids, policy):
    if answer == "found":
        if not label_ids:
            return policy.unlabeled()
        if any(i in blocked_guids for i in label_ids):
            return "deny"
        return policy.no_match()
    if answer == "unreadable":
        return policy.unreadable()
    if answer == "not_applicable":
        return policy.from_other_fields()
    return policy.not_checked()  # also covers unknown values
```

**Before merging.** Run files that the organization labeled through the rule. A label is plain text inside the file, which anyone able to edit the file can alter or strip, so this code catches slips and won't stop a member determined to evade it.